A bioinformatics student, Tomasz, sometimes pastes very long strings into the Claude Code shortcut he wrote, and his lab's folders have spaces in their names. He wants to find out whether either will cause trouble before he shares the shortcut with the lab.

The command-development skill of the plugin-dev plugin, in anthropics/claude-plugins-official, has a testing guide for Claude Code slash commands that suggests tests for both cases. For length, it uses Python to produce a single argument of 10,000 letters:

```bash
> /cmd $(python -c "print('a' * 10000)")
```

For unusual file paths, it suggests four forms: the current directory, the parent directory, the home directory, and a quoted path containing spaces.

```bash
> /cmd ./file
> /cmd ../file
> /cmd ~/file
> /cmd "/path with spaces/file"
```

Here `/cmd` stands for the command under test. The guide groups these inputs under edge-case testing, and its best practices advise against testing only the happy path.